`recommended_model` helps explain a refusal that persists under server-side fallback, the Claude API beta that retries refused requests on another model. When the response is still a refusal and this field names a model, the named model was rate limited or overloaded. There are two ways forward: send the request directly to that model, or raise that model's rate limits.